Documentation for the Zoom Meeting SDK on Android is at https://developers.zoom.us/docs/meeting-sdk/android/, while the API reference is hosted on a different domain, at https://marketplacefront.zoom.us/sdk/meeting/android/index.html. Both addresses are given under the Key Sources heading of a skill for embedding Zoom meetings in native Android apps. That skill, `zoom-meeting-sdk-android`, belongs to the partner-built Zoom plugin for Claude in Anthropic's GitHub repository `anthropics/knowledge-work-plugins`.